**A conversation at the end of round 2**

Two engineers are improving a Claude-powered app by eval hill-climbing (`/claude-api hillclimb`), in which each round applies a change and reruns the same eval. Round directories are named `baseline/`, `v1/` and `v2/`.

**Ines:** I want to see how every case has moved since the baseline. Do I have to merge three result files?

**Tomas:** Open `trajectory/scores.tsv`. Read down for cases and across for rounds. A cell holds that case's mean on the primary metric in that round.

**Ines:** Our runner has no code for that file.

**Tomas:** It shouldn't. The report builder generates it from the `results.jsonl` files, and the full and lite builders calculate it identically. Since it is derived from the results, it can't drift away from them.

**Ines:** `case_17` dropped in the last column. How do I learn why?

**Tomas:** Through the traces. Every rep of every case is saved as `traces/<id>_rep<k>.json` in its round's directory. Compare `baseline/traces/case_17_rep0.json` with `v2/traces/case_17_rep0.json`, as the analyzer does between rounds. Each file is the verbatim conversation as a JSON list of turns: `role` is `system`, `user`, `assistant`, `tool_call` or `tool_result`, there is `content`, and `thinking` and `name` are optional.

**Ines:** Should I put the round's average in `v2/summary.json`?

**Tomas:** No, the report recomputes aggregates from `results.jsonl`. That file is a per-variant header, and everything in it is optional:

```json
{ "description": "Enable web_search tool",
  "target": "system_prompt",
  "suspicious": "val lift not replicated on a second seed" }
```

**Ines:** Can `target` be any word?

**Tomas:** Only `system_prompt`, `skill`, `tools` or `code`.